A Claude Desktop deployment that uses Bedrock can choose a service tier of `flex` or `priority` through managed configuration. That choice became configurable in v1.5186.0, dated 2026-04-28. Local-file and bootstrap remote JSON write it at `inference.serviceTier`, outside the `credential` object. Administrators deploying through MDM with a plist or the registry set the enum key `inferenceBedrockServiceTier`.